A solar-panel monitoring company is handing its cloud setup from one engineer to another. The handover note has two blanks: what access the newcomer needs to look after the organization's registered encryption keys, and where her changes will show up.

Claude Models on Google Cloud (Anthropic managed) controls encryption key registrations with five IAM permissions: `externalKeys.create`, `externalKeys.get`, `externalKeys.list`, `externalKeys.update` and `externalKeys.delete`. The first blank is `roles/claude.admin`, since neither of the other predefined roles, `roles/claude.user` and `roles/claude.viewer`, includes any of the five. The role is granted on the Google Cloud project.

The second blank is Admin Activity audit logs. Google Cloud records all five routes under `/v1/organizations/external_keys` there, the two `GET` routes included, even though most routes of the service use Data Access logs.